**Q: Our remote MCP app has been running internally with a static bearer token and it works fine. I assume we can submit it to the Claude connector directory with the same setup?**

No. According to the directory checklist in the `build-mcp-app` skill (from the `mcp-server-dev` plugin in anthropics/claude-plugins-official), static bearer tokens are for private deployments only, and using one blocks listing in the directory. Your internal deployment is the case where a static token belongs, but a submission needs one of two other options. The first is OAuth, using either the DCR or the CIMD flow. The second is `none`, meaning authless, which the checklist accepts for public-data servers. Auth is a hard review criterion on that checklist, so switch to OAuth or `none` before submitting.